Accurate flagging of concerning student messages, no overflagging of benign ones, and better results than alternative moderation services at the required speed and volume: those were the findings when one K-12 company tested its moderation against established external benchmarks and its own user data. Staff Data Scientist Chris Rohlfs reported them, adding that the check is one of multiple layers of defense. The system tested was MagicSchool's Claude Haiku 4.5-driven moderation layer.